Priya leads a platform team that plans to move a Python library to TypeScript, and she wants to see a real set of translation rules before drafting her own. She finds one in the GitHub repository anthropics/code-migration-kit-with-claude-code, at `examples/run1-toml/RULEBOOK.md`. Its title is "Translation Rulebook — Python (toml 0.10.2) → TypeScript".

The file is something to read, not something to execute. The run1-toml folder holds run artifacts preserved from the kit's first dogfood run, and its README says they are not runnable demos. That run migrated toml 0.10.2, the MIT-licensed PyPI package by uiri and contributors, which was analyzed and never vendored. To point the parity harness (`py_side.py` and `node_side.mjs`) at a local clone, Priya would set `TOML_SRC` to a Python source checkout and `TOML_TS_DIST` to a built TypeScript dist.